Board Game Design is a plugin listed in the Claude marketplace, at claude.com/marketplace/plugins/board-game-design. Its purpose is making a board game or a card game about one's family, one's friends or an idea. According to the listing, the plugin produces the rules, the board and the cards. The listing also says that the game is tested in 2,000 simulated games and comes ready to print.